**Q: We set `seats: 2` in our Claude Approvals policy, so that means two reviewers besides the author, right?**

Not necessarily. In a rule's `verdict` in `.claude/approvals.yml`, `seats` says how many accounts the rule requires, and the pull request's author can be one of them. With `seats: 2`, the author plus one other person can meet the rule.

The field accepts either a number from `0` to `16` or a list of up to eight sets, where each set states a count and which accounts qualify. To require two people who aren't authors, use the list form and take the authors away:

```yaml
verdict:
  claude: comments
  seats: [{ count: 2, from: [humans, "!pr/authors"] }]
```